A subtitle-translation service runs on the first-party Claude API and is opening a second deployment on Claude Platform on AWS. Its developer would like backup handling done on the server in both places. Server-side `fallbacks` offer that, but they are confirmed only on the first-party Claude API, where they are in beta.

The beta value depends on how `fallbacks` is written. The value `"default"` requires `server-side-fallback-2026-07-01`. The array form accepts either `server-side-fallback-2026-07-01` or `server-side-fallback-2026-06-01`, so the July value works for both forms and the June value only for arrays.

On Claude Platform on AWS the feature is unconfirmed, and the SDK middleware is the approach to use for that second deployment. Amazon Bedrock, Vertex AI and Microsoft Foundry don't support server-side `fallbacks` at all.